Long contract-drafting sessions in Diego's Java app sometimes end with a cut-off answer from Claude, and his code has no branch that explains to users what happened. He has been guessing from conversation length whether the model ran out of room.

A stop reason is the value that says why a response ended, and the Anthropic Java SDK gained one for this case. Version 2.51.0, released on 2026-07-23, added the new stop reason `model_context_window_exceeded`, whose name points to the model's context window being exceeded.

Diego should upgrade from 2.50.0 to 2.51.0 or later and add a case for `model_context_window_exceeded` wherever his code examines the stop reason. With that branch in place, the app can show a specific message in place of his length-based guess.